**What the `x-hardening: &hardening` block covers, and what it leaves to you**

`x-hardening: &hardening` gathers the settings that `setup`, `mcp-proxy` and `tunnel-client` share in the Compose file for a Claude Enterprise MCP tunnel. It fixes the user, sets `read_only: true`, drops all capabilities, adds `no-new-privileges:true` and limits logs. The block doesn't finish the security work: these files are a reference deployment, and adapting them to your organization's security requirements remains your responsibility.

```yaml
x-hardening: &hardening
  user: "65532:65532"
  read_only: true
  security_opt:
    - no-new-privileges:true
  cap_drop:
    - ALL
  logging:
    options:
      max-size: "10m"
      max-file: "3"
```